Working from Buenos Aires, a freelance developer drafts README text in Claude Code and client emails in the Claude app. Since the labeling of AI output is tied to a European law, he assumes his own output is left untouched. That assumption is wrong. Claude's machine-readable marks, which are watermarks embedded in text and Content Credentials (C2PA) attached to files, apply wherever Claude is offered, worldwide, and not only in the EU. They cover output from supported models across Claude Platform (API), Claude, Claude Code, Claude Cowork, and Claude Tag. His location makes no difference. What matters is whether the model supports marking, along with one exception: some platforms or features may not support certain marking types.